An empty response from the Claude Code Analytics API, or the message "No team members found" in the Claude Console's team insights table, can mean that Claude Code isn't reporting usage because a setting is disabled. An Admin or Owner looks on the **Data privacy** or **Data controls** page of the Console and enables it if needed, then waits two days for data. Organizations with Zero Data Retention should first review the effect that metrics logging has on it. The setting to look for is **Allow Claude Code metrics logging**.